A long-running tool call inside a Claude API message thread is retained along with the rest of that conversation, under the thread's rules, and message threads are not eligible for zero data retention (ZDR). The same call made without `thread` leaves nothing extra stored. This difference applies to tool results carrying `status: "running"` and to the wait tool on `/v1/messages`, which together make up the feature called async tools.